**The server's judgement under the auto permission policy in Managed Agents**

Under the auto permission policy of the beta Claude Managed Agents API, the server reaches a judgement per invocation. That judgement arrives as one of `BetaManagedAgentsAgentAutoEvaluatedPermissionAllow`, `BetaManagedAgentsAgentAutoEvaluatedPermissionAsk` or `BetaManagedAgentsAgentAutoEvaluatedPermissionDeny`, and its type never differs from the event's top-level `evaluated_permission`. A client must also cope with unknown variants beyond those three, because they belong to an open union. The name of that union is `BetaManagedAgentsAgentAutoEvaluatedPermission`.